An education startup's lead developer has four ideas for a Zoom App on the whiteboard: a shared text editor, a custom layout, a camera feature, and hosting without a server of its own. He wants to see Zoom's own code for each. The repository list in the Zoom plugin for Claude, found in Anthropic's knowledge-work-plugins repository, matches each idea to an official Zoom Apps SDK sample. The text editor is `zoomapps-texteditor-vuejs`, which uses Collaborate Mode. The custom layout is `zoomapps-customlayout-js`, which covers Immersive Mode and the Layers API. The camera sample is `zoomapps-cameramode-vuejs`, which pairs Camera Mode with Immersive Mode. For hosting, `zoomapps-serverless-vuejs` shows a serverless Zoom App on Firebase. Immersive Mode appears in two of these samples, so he can compare how each one uses it.